# Review comments: a proposed compaction setting for a Claude Haiku 5.5 chat service

**The change under review.** A service holds long cached conversations with Claude Haiku 5.5 on the Messages API and currently has no compaction. The author proposes enabling compaction at a token threshold, which summarizes the conversation at a set prompt size. The proposed trigger is 100,000 tokens, and the description says: "This matches the point where long context prices begin. The system prompt and cached tokens don't count toward it."

**Comment 1: enabling compaction is worthwhile.** Anthropic's 45-request sessions on Claude Haiku 5.5 with the 5-minute cache cost $0.729 USD uncompacted. The same sessions cost $0.272 USD at a 150,000-token trigger, $0.082 USD at 90,000 and $0.075 USD at 50,000.

**Comment 2: the counting assumption is wrong.** The trigger looks at the entire prompt, which includes the system prompt, cache reads and cache writes. Caching a large prefix does not delay compaction.

**Comment 3: a trigger at the price boundary leaves no headroom.** Compaction happens on the first request whose prompt has already reached the trigger, and the summary is written from that prompt plus a few tokens (44 in the test). With 10,000 tokens arriving per user turn, Anthropic saw this total land up to 7,269 tokens past the trigger. An overshoot like that on a 100,000-token trigger would put the summary's prompt into long context prices, which Claude Haiku 5.5 charges above 100,000 tokens.

**Requested change.** Lower the trigger to 90,000. At that value the largest prompt in the test was 97,269 tokens, which stayed below the boundary. Because the figure comes from 10,000-token turns, please log prompt sizes from the `usage` fields and confirm that this service's prompts also stay under 100,000.